**Porting Managed Agents calls between Python, TypeScript and Go**

Moving Claude Managed Agents code from Python to TypeScript leaves method names such as `create` and `retrieve` unchanged. Moving it to Go takes a translation: names are capitalized, making a resource is spelled `New`, and fetching one is spelled `Get`. In all three languages the resources hang off a beta namespace on the client, written `client.beta` in Python and TypeScript and `client.Beta` in Go.

```
client.beta.agents.create     ->  client.Beta.Agents.New
client.beta.agents.retrieve   ->  client.Beta.Agents.Get
```